**Q: One of our quotes lists a ±0.0005 tolerance, so Claude for Manufacturing will record that as something we can hold. And if a file disagrees with me, the file wins?**

Both assumptions are mistaken. The plugin's `onboarding` skill tells Claude not to take vocabulary or a capability from a single document; its example is that one quote saying "tolerance ±0.0005" is not a demonstrated capability. Claude is told to require two consistent sources, or else ask you. When a file contradicts you, the file loses. Your answer is the one recorded, and the contradiction is stated once along with the file name, so that a stale document gets found.